**Continuing a finished subagent from code (Claude Agent SDK)**

Picking a subagent back up from your own code means saving two identifiers during the first query and handing them to a second one. The session is identified by `session_id`, found on the streamed messages. The subagent is identified by `agentId`, parsed from the Agent tool result text. In the second query the agent ID goes into the prompt, and the session ID goes into the `resume` option, which Python sets on `ClaudeAgentOptions` as `resume=session_id`.

```python
# During the first query
if hasattr(message, "session_id"):
    session_id = message.session_id

# Options for the second query, whose prompt names the agent ID
options = ClaudeAgentOptions(
    allowed_tools=["Read", "Grep", "Glob", "Agent"], agents=AGENTS, resume=session_id
)
```